# Who controls a project tag's value in Claude Enterprise

Project tags are a beta feature of Claude Enterprise plans for reporting project spend by an organization's own codes. Control over them is divided. An Owner defines the tag (a category such as `cost_code`) and its values (codes such as `CC-1042`), and the people working in a project choose the value that it carries. The feature is on automatically for eligible organizations, yet it has no effect until an Owner creates the first tag. An organization that wants project tags turned off asks its account team.

Once a tag exists, edit access to a project includes the ability to change that project's tags. An editor can also clear a tag, provided that it isn't required. No lock exists to freeze a value. The new version of projects (beta) is stricter, since only a project's creator can tag it there.

The "Required" toggle, available when an Owner creates a tag, makes users set a value on new projects. Its reach has two boundaries. First, it covers only new projects created on the web, so projects that already exist are left as they are. Second, it blocks removal only on the web. A web user can replace a required tag's value with a different one but can't take it away, whereas the Admin API remains able to remove it.

A required tag therefore doesn't guarantee that every project has a value. Spend in a project that lacks one appears as "No tag value" in the Spend by project report.